**Q: I'm trying to work out which signed-in user called my MCP tool. I read `subject` from the token and it's `None` for every single person. Am I looking in the wrong place?**

You're looking in the right place. An MCP (Model Context Protocol) server finds out which person sent a request from the `subject` field of the OAuth access token that comes with the request. The field isn't filled in for you, though: until you set it, `subject` is `None` for everyone.

Set the field before you depend on it. It matters when people sign in with their own accounts and your tools use handles, the IDs that identify saved records. The server saves who may use each handle, reads `subject` to identify the requester, and refuses anyone who isn't on the list.